**Code review: a script that calls the tunnel certificate API for Claude Enterprise MCP tunnels**

The pull request adds a job that registers a certificate authority (CA) on two MCP tunnels every night. It calls Anthropic's tunnel certificate API directly, which is the same API that the tunnel stack's setup component uses to add its CA. The job authenticates with one setup token stored in the repository's secrets.

**1. The beta header is missing.** The tunnel certificate API is in beta. Any code that calls it with a setup token is required to send this header:

```http
anthropic-beta: mcp-tunnels-2026-06-22
```

Please add it to every request the job makes.

**2. One token can't serve both tunnels.** A setup token works for one tunnel, and the same is true of a connect token. Ask an Owner or Primary Owner to create a separate setup token for each tunnel in claude.ai.

**3. The stored token won't last.** The Owner selects the lifetime, and the options for a setup token are 1 day and 7 days. A nightly job would outlive either one. The token's purpose is to permit adding, viewing, and revoking the tunnel's CAs, and a running install works without it. An Owner should revoke it when setup is done.

**4. Nightly additions would hit the CA maximum.** A tunnel has room for 2 CAs. All CA certificates that haven't been revoked take up a place, and that includes expired ones. At the maximum, claude.ai shows "Limit of 2 certificates reached", or setup fails.

**Requested change:** remove the schedule, run the script by hand with a fresh per-tunnel token, and check the tunnel's unrevoked CAs before adding one.